Which variables a programmatic token rotation needs depends partly on how the tunnel was installed. For Claude Platform MCP tunnels (research preview) on Docker Compose, a workspace-scoped federation rule calls for the `wrkspc_...` ID in `ANTHROPIC_WORKSPACE_ID`. The `tnl_...` tunnel ID goes in `TUNNEL_ID` only when you also supplied it at install time. Every rotation needs the `fdrl_...` Workload Identity Federation rule ID in `ANTHROPIC_FEDERATION_RULE_ID`, your organization ID in `ANTHROPIC_ORGANIZATION_ID`, and an OIDC JWT in `ANTHROPIC_IDENTITY_TOKEN`.